A research dashboard lets customers choose which Claude model runs their reports. Some reports call a slow database export, and the developer keeps a hand-edited list of models that can continue working while that export runs. The list needs attention whenever the model menu changes.

The feature in question is async tools on the Messages API, where an application answers a slow tool call with a `tool_result` whose `status` is `"running"` and delivers the result later. Support depends on the platform and the model.

On the Claude API, code can look up the answer directly. Read this value for the chosen model from the Models API:

```text
capabilities.async_tools.supported
```

The dashboard can then use async tools only for models that report support. If the installed SDK lacks the async tool types, update to its latest version.